GitLab offers AI support on merge requests and code review, as described in its listing on the Claude Marketplace. Under the line "Review changes with more context," the listing says this support helps teams catch issues earlier, before release. It is one of five capabilities that the listing sets out for GitLab, a DevSecOps platform labeled "Powered by Claude."